**Using Claude Managed Agents on Amazon Bedrock from C#**

A team that wants to work with Claude Managed Agents on Amazon Bedrock from a C# application depends on support that the Anthropic C# SDK gained on 2026-12-01. An error code called `storage_not_ready` was introduced on the same date. Both changes were delivered in the release numbered 13.16.0.